# Code review: upgrading a TypeScript service to `@anthropic-ai/sdk` v1 behind a gateway

The pull request moves a service to v1 of the Anthropic TypeScript SDK, which uses Claude API version `2026-10-21` and sends `apiKey` as `Authorization: Bearer <key>`. One gateway in the path still reads `X-Api-Key`.

**Comment 1: the key goes out twice.** The submitted client:

```typescript
const client = new Anthropic({
  apiKey,
  defaultHeaders: { "X-Api-Key": apiKey }
});
```

Setting the header by hand is right, but the SDK still puts the key in `Authorization`. Null that header out:

```typescript
const client = new Anthropic({
  apiKey,
  defaultHeaders: { "X-Api-Key": apiKey, Authorization: null }
});
```

**Comment 2: the credential-free client uses the v0 spelling.** A second client has no key because its proxy adds the credential, and it says so with `"X-Api-Key": null` in `defaultHeaders`. In v0 you could use either that or `Authorization: null`. In v1 only `Authorization: null` is accepted, so please change it.

**Comment 3: these defaults don't reach the worker.** The environment work poller and worker are given a key of their own. They therefore omit `X-Api-Key` and `Authorization` default headers from their requests, and the fix in comment 1 has no effect on that traffic.

**Comment 4: finish the search.** Our log filter and our test stubs still look for `X-Api-Key`. Any code of ours that reads that header, middleware included, needs updating for clients that now send `Authorization`. If the gateway's owners can change it to use `Authorization`, the override in comment 1 can be removed.